Cache misses on advisor calls, or a 400 error on the request after a tool definition changed, can share one cause in the Claude API's beta advisor tool, which lets an executor model consult an advisor model. Turning advisor-side prompt caching on or off partway through a conversation disrupts the cache and also modifies `tools`, which the next request may reject. Avoid both by fixing the tool's `caching` setting at the start and leaving it untouched.